The progress screen of a podcast production tool shows labels for each stage of a large transcript-editing job, and some stop mid-word. The developer suspects her own rendering code and has started hunting for a truncation bug. The labels come from Claude Managed Agents (beta), where dynamic workflows let the agent start a workflow run for work with many pieces, and runs and their phases have names and descriptions.

The shortening happens on the platform. Run names and phase names are cut to 64 characters, and descriptions are cut to 256 characters. These limits are server-set and not configurable. She can size the interface for names of up to 64 characters and descriptions of up to 256. Anything her code needs in full, such as a long episode title, should be kept somewhere other than a run or phase name.